**When the selected model is missing or unavailable in the TypeScript Agent SDK**

A model that doesn't exist and a model that your account or deployment can't access share one error value in the TypeScript Agent SDK: `'model_not_found'`. It can appear in the optional `error` field of an assistant message (`SDKAssistantMessage`). The other possible values are `'authentication_failed'`, `'oauth_org_not_allowed'`, `'account_on_hold'`, `'billing_error'`, `'rate_limit'`, `'overloaded'`, `'invalid_request'`, `'server_error'`, `'max_output_tokens'`, `'cloud_credential_error'` and `'unknown'`. Together these twelve strings make up the type `SDKAssistantMessageError`.

```typescript
if (message.type === "assistant" && message.error === "model_not_found") {
  console.log("Model doesn't exist or isn't available to this account or deployment");
}
```